Marcus is adding Claude-written notes to the passages in his museum archive's search index. His improvised prompt, "tell me about this paragraph," doesn't state the purpose, the length, or which text is the paragraph and which is the whole catalogue.

Contextual retrieval, from Claude Academy's "Claude with Amazon Bedrock" course, uses a prompt that covers all three. It states the goal, wraps the full text in `<document>` tags and the passage (the chunk) in `<chunk>` tags, and closes by limiting the reply to the context alone:

```
Write a short and succinct snippet of text to situate this chunk within the 
overall source document for the purposes of improving search retrieval of the chunk.

Here is the original source document:
<document>
{source_text}
</document>

Here is the chunk we want to situate within the whole document:
<chunk>
{text_chunk}
</chunk>

Answer only with the succinct context and nothing else.
```

Marcus fills `{source_text}` with the catalogue and `{text_chunk}` with one passage per request.